A backend developer at a logistics firm likes working with Claude in the terminal, but her team buys all of its AI models through Azure and wants this tool to follow the same route. The Claude Code CLI can use Claude models through Microsoft Foundry, so it fits that arrangement.

Setup has three core stages. First she provisions a Microsoft Foundry resource and creates deployments of the Claude models inside it. Next she configures Azure credentials, choosing an API key, Microsoft Entra ID or a bearer token. Then she sets the environment variables that switch the integration on. With Entra ID on her laptop and a resource called `my-resource`, the shell side looks like this:

```bash
az login
export CLAUDE_CODE_USE_FOUNDRY=1
export ANTHROPIC_FOUNDRY_RESOURCE=my-resource
```

She also sets the deployment names she chose as Claude Code's model variables, which pins the model versions.